**Proving that a Kubernetes tunnel change is finished**

Both conditions must hold before a change to a Claude Enterprise MCP tunnel on Kubernetes is done: every old pod is gone, and every new pod is connected to Anthropic, the state shown as Ready. The deployment tool makes no difference, since Helm, Argo CD and `kubectl apply` installs all look in the same way. Run `kubectl -n mcp-tunnel rollout status deployment/mcp-tunnel` first, then `kubectl -n mcp-tunnel get pods -l app.kubernetes.io/component=gateway`.